**Worked example: correcting a draft paragraph about Anthropic and the DSA**

A writer preparing a newsletter item about Claude in Europe drafts the following:

> "Anthropic has 45 million users in the EU, and EU users have several DSA contact points to choose from."

Both halves of the sentence are wrong.

*The number.* The 45 million figure is not a count of Anthropic's users. It is the threshold set out in Article 33(1) of the DSA, and Anthropic uses it as the yardstick for its average "monthly active recipients" in the EU, the measure it reports for its online services there. When Anthropic calculated that average for the six months ending 31 October 2025, it concluded that the result fell well below the threshold. A correct sentence names the measure, gives the direction of the comparison and keeps the date.

*The contact.* Anthropic names one contact point for EU users under the DSA. It is the chat tool on the Claude Help Center page "Designated Point of Contact for Users in the EU", which serves as the single point of contact. EU users can open a support inquiry through it.

The revised paragraph reads:

> "For the six-month period ending 31 October 2025, Anthropic concluded that its average monthly active recipients in the EU were well below the 45 million threshold in Article 33(1) of the DSA. Users in the EU can open a support inquiry with the chat tool on the Claude Help Center page 'Designated Point of Contact for Users in the EU', which is Anthropic's single point of contact for them under the DSA."